For each overnight batch, a comic publisher's lettering checker needs one status line in its job table, and the developer has been parsing the agent's closing remarks to get it. Claude Managed Agents (beta) provides a structured answer. A workflow run, one execution of a program the agent wrote to run many agents, always finishes its `workflow_run.*` events with `workflow_run.status_ended`, and that event's `result` says how it ended. A finished workflow looks like this:

```json
{"type": "completed"}
```

A run that reached its lifetime limit reports the error form:

```json
{"type": "error", "error": {"type": "timeout_error", "message": "..."}}
```

The `message` is safe to log, so it can go straight into the job table next to `error.type`. Note that `completed` means the workflow finished running; it doesn't say whether the work passed.